**Flashcards: Claude plans, Claude Code and zero data retention**

These cards concern legacy zero data retention (Legacy ZDR), the arrangement under which Anthropic does not store prompts or responses at rest after the API response is returned, except where needed to comply with law or combat misuse.

**Card 1.** *Which credentials put Claude Code inside Legacy ZDR?* API keys from a Commercial organization, that is, an organization under Anthropic's Commercial Terms of Service and not a consumer Claude account.

**Card 2.** *What changes when Claude Code metrics logging is on?* Productivity data, such as usage statistics, is exempted from Legacy ZDR and may be retained.

**Card 3.** *A Max subscriber runs Claude Code. Covered?* No. Free, Pro, Max and Ultra are consumer plans, excluded in Claude Code as well as in the web, desktop and mobile apps.

**Card 4.** *Is Claude Code on Claude Enterprise under Legacy ZDR?* No. It has a ZDR offering of its own, open only to qualified Claude Enterprise accounts, and Anthropic must enable it separately.

**Card 5.** *Who is the page at https://code.claude.com/docs/en/zero-data-retention for?* Claude Enterprise organizations only.

**Card 6.** *Are the Claude Teams and Claude Enterprise product interfaces ZDR-eligible?* They are not. The single exception is Claude Code on Claude Enterprise, through its separate offering.

**Card 7.** *And Claude for Excel?* It is not currently ZDR-eligible.